Max subscribers who ran Claude Opus 4.7 in Claude Code gained access to an additional mode with release 2.1.111, and the availability was tied to that model. The same release dropped a startup requirement, so that passing `--enable-auto-mode` was no longer necessary. The Claude Code feature affected by both changes is auto mode.